Turning off Anthropic Human Review and using a customer-managed key both give a Claude Platform workspace more control over its data while the storage remains Anthropic-managed. Anthropic continues to store encrypted copies of prompts and responses for a workspace on that storage, so it does not count as being on Enterprise Frontier Safeguards (EFS, in beta). The name for this arrangement on Anthropic-managed storage is Enterprise Data Controls.